**Q: I've never used Claude Skills. Do I have to spell out every cell and slide, or can I just say roughly what I want?**

A single sentence is enough to start. Skills are packaged instructions and helper scripts that Claude loads for a task, and Anthropic's document skills handle the complexity for you. The Claude Cookbook tutorial "Introduction to Claude Skills" (October 14, 2025), which uses the beta Messages API in Python, showed one-line prompts for Excel and PowerPoint:

```python
prompt = "Create a quarterly sales report Excel file with revenue data and a chart"
prompt = "Create an executive summary presentation with 3 slides about Q3 results"
```

Write a longer prompt when you want more control over the result. For a spreadsheet, that means listing specific requirements such as income and expense categories, formulas for totals and basic formatting.